`healthz` and `readyz` are the two check paths under `/cma-server/` on a self-hosted Claude Managed Agents server on Kubernetes. The first tests your TLS load balancer or ingress from outside the cluster and answers `{"status":"ok"}`:

```bash
curl -s https://<host>/cma-server/healthz
```

The second matters to a load balancer that reaches pods directly. It must probe `/cma-server/readyz` on each pod and skip any that returns `503`. Traffic sent through the `cma-server` Service already goes only to ready servers.